**Order of events in a ppt-template run**

In Anthropic's repository anthropics/financial-services, the financial-analysis plugin's ppt-template command gives Claude five numbered instructions. They lead from a user's PowerPoint template to a packaged skill.

**First, the file.** This step applies only when no template has been provided. Claude is then told to ask for the path to a .pptx or .potx file, and that file should hold the slide layouts and branding the user wants.

**Second, the method.** Claude loads the full instructions of the ppt-template-creator skill by way of `skill: "ppt-template-creator"`. The workflow in that skill governs how the template is analyzed and how the new skill is generated.

**Third, the details.** Two further items are collected: the company or template name, for naming the skill, and the primary use cases.

**Fourth, the build.** Executing the workflow has four parts, listed in this order:

- Claude analyzes the structure of the template, covering its layouts, placeholders and dimensions.
- Claude generates a skill directory that contains `assets/` and `SKILL.md`.
- Claude creates an example presentation in order to validate the result.
- Claude packages the skill.

**Fifth, the handover.** The packaged skill is delivered to the user.

Validation sits between generation and packaging in this sequence, so the example presentation is made before the skill is packaged and handed over. The deliverable named in the last instruction is the packaged skill.